**Is it true that DoorDash brought AI into its coding interviews before Anthropic did?**

That is what Boris Cherny believed, though he hedged it. In his Office Hours interview with DoorDash co-founder and CTO Andy Fang, Cherny, the creator of Claude Code at Anthropic, said DoorDash "famously" started using AI in coding interviews "pretty early, I think, before even we did." The early start is his characterization, and the comparison with Anthropic is his recollection, qualified with "I think." He used the remark to lead into a question about how DoorDash finds people who succeed in an environment of experimentation.